A museum's exhibition team drafted a whole show in Claude Enterprise: conversations, uploaded floor plans, shared projects, and generated label text. Now a developer is asked to gather that material into the exhibition's records along with who was on the team.

The Compliance API reads this content, and the Enterprise Admin API key scope for it is `read:compliance_user_data`. It reads chats, files, projects, and artifacts, which covers the drafts. It also reads session transcripts, organization users, group members, and user preferences, the last of which is in beta.

The scope works only while the Compliance API is on. It is a read scope; deleting content belongs to the separate `delete:compliance_user_data` scope, which the export doesn't need. An organization owner may select it on a key for their own organization, and the primary owner may select it too.